The Zoom Video SDK, Zoom's toolkit for fully custom video sessions, does not use Meeting IDs or `join_url`. It also does not use the join payload fields of the Zoom Meeting SDK, `meetingNumber` and `passWord`. The `build-zoom-video-sdk-app` skill in the partner-built Zoom plugin, in Anthropic's knowledge-work-plugins repository, states this as part of its routing guardrail. The skill's web join call takes a topic and a signature:

```javascript
await client.join(topic, signature, userName, password);
```